**The `usage` field of a Claude Managed Agents session**

`usage` on a Claude Managed Agents session reports cumulative consumption:

```
input_tokens
output_tokens
cache_read_input_tokens
cache_creation     (5-minute and 1-hour entries)
list_cost          (whole US cents, public list rates)
active_seconds
server_tool_use    (counts)
```

The cache TTL is 5 minutes by default. An identical snapshot is emitted as a `session.usage` event right before every idle. The field is meant for tracking cost. It does not limit spending, and enforcing a cap requires a session budget.